SDK tracing fills gaps that API tracing has in OpenTelemetry coverage on Claude Platform. Client tools executed by the tool runner are traced by it, and so are tools in a self-hosted sandbox. It also records other requests made from the Anthropic SDK, with uploading files as one example. API tracing used by itself captures none of these, while the two options used together capture them all.